A sample size worked out through interactive statistical power analysis, alongside recommendations grounded in FDA guidance documents and ClinicalTrials.gov, is among the things a protocol writer gets from one skill in the Claude for Healthcare plugin. Before the study goes ahead, a biostatistician must still review the work and validate that sample size. Both the feature and the requirement come from the README of the Clinical Trial Protocol skill in anthropics/healthcare.